**As I understand it, Claude Code doesn't wait for the organization's HIPAA answer if this machine has already recorded my login as under HIPAA. Is that right for hipaa-default?**

That is right. The `hipaa-default` mod, built into Claude Code for organizations under HIPAA, is seated once a session knows its organization is under HIPAA. Until the organization's answer comes, the machine's record of the same login being under HIPAA counts as knowing, so the record is enough to seat the mod. The record has to be for that same login. When the mod was seated by such a record, it stays until that login's own answer comes without the HIPAA mark.